Sampling parameters on the Claude API are `temperature`, `top_p`, and `top_k`. With Claude Haiku 5.5, including them in a request can return an error, which counts as a breaking change from Claude Haiku 4.5. The required action is to omit all three. A shared request builder that adds one of these parameters to every call should stop doing so for requests addressed to Claude Haiku 5.5.